SharedArrayBuffer, JavaScript's shared-memory API, requires cross-origin isolation. The Meeting SDK Web reference in the Zoom plugin of Anthropic's knowledge-work-plugins repository compares five methods of enabling it:

| Method | Type | Custom headers | Best for |
|---|---|---|---|
| Cross-Origin Isolation | Permanent | Yes | Production |
| Credentialless Headers | Permanent | Yes | Production with third-party content |
| Document-Isolation-Policy | Permanent | Yes | Chrome/Edge 137+ with iframes |
| Service Workers | Permanent | No | GitHub Pages, static hosts |
| Chrome Origin Trials | Temporary | No | Testing only |